**Request headers for List Academy Enrollments**

`Authorization` and `anthropic-version` are the two headers in the documented example for List Academy Enrollments, the Claude API endpoint that lists Claude Academy enrollments. `Authorization` carries the key as a bearer token, and the optional `anthropic-version` header is set to `2026-10-21`:

```bash
curl https://api.anthropic.com/v1/organizations/academy/enrollments \
    -H 'anthropic-version: 2026-10-21' \
    -H "Authorization: Bearer $ANTHROPIC_API_KEY"
```

The key is an Admin API key with the `read:academy` scope. The endpoint serves Claude Enterprise organizations, excluding those with HIPAA readiness enabled, and does not serve Claude Platform (Claude Console) organizations.